Section 9.4.6, Planned Interim Analyses, in the FDA clinical protocol template of Anthropic's anthropics/healthcare clinical-trial-protocol skill asks how endpoints will be monitored, how frequently, and what the specific definitions of the proposed halting guidelines are. If an interim analysis is being done, the protocol should discuss its impact on the final efficacy analyses, particularly on Type I error. The content should be consistent with Section 7, Study Intervention Discontinuation and Participant Discontinuation/Withdrawal.